**I run a documentation site and want to let Claude Code fetch our pages. What name do its requests go by?**

`Claude-User`. Claude Code 2.1.83, released March 25, 2026, improved its `WebFetch` tool so that it identified itself as `Claude-User`. The stated purpose fits your situation: site operators could recognize Claude Code traffic and allowlist it via `robots.txt`. Use `Claude-User` as the name you look for in incoming traffic and the name you allow in your `robots.txt` file. The change applied to requests made through `WebFetch`.